Consider a release agent on `claude-opus-5-6` with two custom tools: one runs a staging check that takes minutes, and the other ships to production. If the check is answered right away as still running, the model continues its work and may call the shipping tool while the check's outcome is unknown. The shipping handler itself therefore has to verify that the check passed, rather than trust Claude's interpretation of a tool result. This ordering risk comes with async tools on the Claude Messages API, and it applies equally to payments and other risky steps that need an approval first.